Before exposing a grain-pricing server to Claude, an engineer at an agricultural cooperative wants to know whether the organization's connection into its private network dates from an early trial. The setup instructions she is following mention controls that she can't find on screen.

The connection is an MCP (Model Context Protocol) tunnel, and its page in claude.ai answers the question. A research preview tunnel has at least one of these signs:

- The page shows a **Beta** badge.
- The page shows **Beta token**.
- The page has no **Connect tokens** section.

Any one of them is enough to identify it. When the cooperative's tunnel turns out to be a research preview tunnel, she reads Anthropic's guidance on upgrading from research preview first, before she adds a route or a connector for the pricing server in Claude Enterprise.